Requesting access to a research preview is the first step when your own app or agent needs Claude to use a Model Context Protocol (MCP) server that has no public endpoint. This holds whether you build with the Messages API or with Managed Agents. The preview to ask for is MCP tunnels on Claude Platform, which give Claude a path to MCP servers inside a private network.